# Design note: size an MCP App view by its container, not its mode

**Context.** An MCP App view (one rendered instance of the app's UI) can appear in three places in Claude on the web and in Claude Desktop: the conversation, the side panel next to it where the panel is available, and full screen across the chat area.

**Rejected option: branch on `displayMode`.** The host context, which a script reads with `app.getHostContext()` in the MCP Apps SDK, includes the current mode as `displayMode`. Its value is `fullscreen` for the side panel and also for full screen. A rule such as "three columns when `fullscreen`" would therefore put three columns into a panel at its narrowest.

**Chosen option: branch on `hostContext.containerDimensions`.** This field holds the size of the view's container in pixels, and its contents depend on the mode:

| Mode | Fields |
| - | - |
| `inline` | `width`, `maxHeight` |
| `fullscreen` | `width`, `height`, once Claude has measured the container |

Because the `fullscreen` values depend on that measurement, this TypeScript checks for `width` before using it:

```ts
const size = app.getHostContext()?.containerDimensions;
document.body.classList.toggle("compact", !!size && "width" in size && size.width < 600);
```

The 600-pixel breakpoint is the app's own choice.

**Widths to design for.** By default, the side panel opens at about half the width of the chat area. Its minimum width is about 320 pixels, so the compact layout has to remain usable at that size.

**Placement of controls.** Buttons and inputs stay within `safeAreaInsets`. For a view in the side panel, Claude reports an inset on the edge that sits next to the conversation.